**Q: I'm new to this. My Zoom Virtual Agent web embed also needs some backend work, and I have bigger architecture questions. Where does the Zoom plugin's web skill send me for those?**

The `virtual-agent/web` skill, in the partner-built Zoom plugin in Anthropic's knowledge-work-plugins repository, covers the Zoom Virtual Agent SDK for web embeds and chains to other skills in the same plugin for neighboring topics. Its "Chaining" list gives paths relative to the skill's own folder.

For product-level architecture and drift checks, it points to the parent virtual-agent skill at `../SKILL.md`. Contact Center web context comes from the contact-center/web skill at `../../contact-center/web/SKILL.md`. Backend workflows that involve OAuth or REST go to two skills: the oauth skill at `../../oauth/SKILL.md` and the rest-api skill at `../../rest-api/SKILL.md`.